A trip-planning app needs current opening hours and must read the links that travelers paste in. Its developer maintains a fragile scraper and wants Claude's server-side tools to take over: web search for lookups and web fetch for retrieving pages. Support differs by platform.

- On the first-party Claude API and Claude Platform on AWS, both tools are generally available.
- Amazon Bedrock supports neither tool.
- Google Cloud Vertex AI has web search only in the basic `web_search_20250305` version, without the `_20260209` dynamic filtering, and has no web fetch.
- Microsoft Foundry has both tools as generally available, but Hosted on Azure deployments are limited to basic `web_search_20250305` and basic `web_fetch_20250910`.

Because the app needs both searching and fetching, Bedrock and Vertex AI cannot cover it with these tools alone. The developer picks among the Claude API, Claude Platform on AWS and Foundry.